**Combined prompt-and-answer file**

A combined prompt-and-answer file is an eval layout in which each test prompt is stored next to its reference answer in a single file. For hill-climbing on a Claude-powered app, meaning rounds of change, re-run and comparison against a fixed eval, this layout is unsafe: access to that file exposes the answers along with the prompts. The file is split before the first round, so that the answers stay with the grader and out of reach of the model under test.